About 410 input tokens can be trimmed from a Claude computer use request by disabling `zoom` with `configs`. The saving comes out of a default overhead of roughly 4,500 input tokens, more precisely around 4,520 on most supported models and around 4,590 on Claude Sonnet 5. Both the tool use system prompt and the definitions of the toolset's member tools are included in that total, which is billed under standard tool use pricing. These numbers describe `computer_toolset_20260801`.